**Seven variants on an effective spend limit row**

Seven variant names appear twice on each row of the effective spend limit report in Anthropic's Terraform provider. The names are `organization`, `organization_service`, `rbac_group`, `seat_tier`, `usage_tier`, `user` and `workspace`. One copy sits under the row's `scope` block, and an identical list sits under its read-only `source` block. The rows themselves are the entries of `items`, and the data source that returns them is `anthropic_beta_effective_spend_limits`.

```text
items.scope.<variant>
items.source.<variant>

<variant>: organization, organization_service, rbac_group,
           seat_tier, usage_tier, user, workspace
```